CloudTrail data events and Data Access logs are the two cloud provider logs for auditing requests to the Skills API, which manages Agent Skills for Claude, and each has to be turned on. AWS CloudTrail data events serve Claude Platform on AWS. Data Access logs, part of Cloud Audit Logs, serve Claude Models on Google Cloud (Anthropic managed). The Google Cloud logs can miss actions taken in the Claude Console. Covering those requires turning on the Compliance API and using its Activity Feed.